`grpc_endpoint` under `[openshell.drivers.docker]` in `gateway.toml` is the setting that got the claude-quickstarts `openshell/` demo working on the one rootless Docker host tested:

```toml
[openshell.drivers.docker]
grpc_endpoint = "https://10.0.2.2:17670"
```

The address also had to be added to the server certificate before restarting the NVIDIA OpenShell gateway, which stays bound to `127.0.0.1`:

```
openshell-gateway generate-certs --output-dir ~/.local/state/openshell/tls --server-san host.openshell.internal --server-san 10.0.2.2
```

The fix may not carry over. `10.0.2.2` reaches the host only when slirp4netns runs without `--disable-host-loopback`, Docker's stock `dockerd-rootless.sh` normally passes that flag, and that case is untested.